**Troubleshooting: custom tool calls and permission outcomes in Claude Managed Agents**

These entries cover custom tools, which your application runs itself, in the Claude Managed Agents beta. Each call carries an `evaluated_permission` value of `allow`, `ask` or `deny`.

**A denied call ran anyway.** The correct response to `deny` is to skip the call, and the agent is told through a tool result that it was denied. Check whether your handler reads the field at all. If you rely on an SDK tool runner or environment worker, check its version, because older ones can run denied calls. Outcome handling is built into both from Python SDK 2.16.0, TypeScript SDK 1.16.0 and Go SDK 2.17.0 onward.

**The SDK is up to date, but a call is still waiting.** Look for a `session.status_idle` event whose `stop_reason.type` is `requires_action`. Its `stop_reason.event_ids` lists the calls waiting on you. If one of them has the outcome `ask`, your application probably hasn't answered it. Tool runners and environment workers leave that step to you, so send a `user.tool_confirmation` event with the call's event ID in `tool_use_id`. In a session with async tools, the idle event might never come, so answer when the tool-use event arrives.

**A tool ran after the session was interrupted.** An interrupt is one way a call can close before your code executes it. Closed calls should be skipped, so test for this before running the tool.

**A confirmation returned a 400 error.** The API accepts `user.tool_confirmation` only for events whose outcome is `ask`. Calls that the server denied under the `auto` policy can't be overridden.